**`GIT_SSL_NO_VERIFY` with Anthropic-managed git**

`GIT_SSL_NO_VERIFY` is applied selectively on a Claude Code self-hosted runner (v2.1.283 or later) that uses Anthropic-managed git. The runner's own clone and fetches run without it and check certificates. Git inside the session, and a `command` hook, get `http.sslVerify=false` in place of the variable, so checks stay off for other hosts. They also get `http.<url>.sslVerify=true` entries that keep checks on for Anthropic-managed git. The `checkout` and `post-session` hooks get the same configuration when the session has a repository on Anthropic-managed git. Self-hosted environments are in public beta on Team and Enterprise plans.